Keeping an agent on Claude Opus 4.8 after the removal of fast mode takes two steps if the agent has `speed: "fast"`. First, update it with a `model` object that has no `speed` and that restates every setting worth preserving. Second, because the result is a new agent version, make the same changes as for a model retirement so that the new version gets used. This procedure applies to every such agent in Claude Managed Agents.